# Worked example: identifying a per-user token usage call to the Claude API

Suppose a developer inherits a reporting script that talks to Anthropic's Claude API and finds this request in it:

```
GET /v1/organizations/analytics/user_usage_report
```

The path can be read from left to right. After the `/v1` prefix come the segments `organizations` and `analytics`, which place the call among the organization analytics endpoints. The last segment, `user_usage_report`, matches the name of the reference page that documents it, "User Usage Report".

On that page, which sits in the beta API reference on platform.claude.com, the operation is called "Get Per-User Token Usage". It is a GET request, and it returns token usage for each user across a date range. The developer can conclude that the script retrieves token usage figures broken out by user over a span of dates.

One more detail belongs in the developer's notes. Anthropic's description of the endpoint begins with the tag [Legacy]. An accurate comment above the request would record that it calls the User Usage Report, that it fetches per-user token usage across a date range, and that Anthropic lists it as a beta endpoint marked [Legacy].